**Q: Beyond the body, what can I set per command in a Claude Code plugin's `commands` map? I mainly want an argument hint.**

Each entry in the `commands` object map of `plugin.json` accepts four optional fields, alongside its required `source` or `content`:

- `description`: a string shown for the command.
- `argumentHint`: a string displayed after the command name, such as `[file]`.
- `model`: a string giving the command's default model.
- `allowedTools`: an array of strings naming tools the command may use without prompting.

```json
{
  "commands": {
    "status": {
      "source": "./commands/status.md",
      "description": "Show the current deployment status",
      "argumentHint": "[env]"
    }
  }
}
```

In this example, `[env]` appears after the command name. Every entry still needs exactly one of `source` or `content`.